**In-place summarization and its alternatives**

In-place summarization replaces older turns with a digest while keeping the later turns. In the Claude API it fails the prefix check, which passes a thinking block only when everything before it is unchanged, and it invalidates the prompt cache from the edit onward. Server-side compaction or context editing should do the trimming instead. An application that compacts on the client for Claude Fable 5.1 has one simple option: send a single summary message plus the new user turn and nothing else. No thinking blocks carry over, so nothing fails, and the model thinks afresh.